**Fewer exchanges to reach the same answer in Claude**

A chat that opens with a half-formed request often needs several more turns: one to state the real goal, another to add a related question, another to supply missing background. Each of those turns is a message sent against Claude's usage limits. Deciding beforehand exactly what help is wanted, merging related questions and putting the background in the opening message avoids much of that. This habit, planning the conversation in advance, is one of the best practices for Claude usage limits.